If events in a Zoom Meeting SDK Web Component View app seem to behave at random, the listeners are the place to look: they may have been attached more than once, or they may have been removed too soon. The rule is worded "Random event behavior -> listeners attached multiple times or detached too early." It is the third branch of the fast decision tree in the Zoom plugin's 5-minute preflight runbook, found in Anthropic's knowledge-work-plugins GitHub repository.